**Q: One of my evaluation checks for a Claude feature stays red after a dozen prompt revisions. Do I just keep going until the wording is right?**

Before revision thirteen, ask whether wording is the right lever for that check. Anthropic's prompt engineering guide concentrates on success criteria that you can control through prompt engineering, and some criteria and failing evals (tests of output against your criteria) are better solved another way. Latency and cost are an example: choosing a different model can sometimes improve them more easily than changing the prompt. Look at what the red check measures. If the prompt can control it, prompting techniques apply. If it measures something such as latency or cost, consider a different model before revising again.